**`SummaryIndex` and `VectorStoreIndex`**

`SummaryIndex` and `VectorStoreIndex` are two LlamaIndex index classes imported from `llama_index.core`. The Claude Cookbook RouterQueryEngine notebook (March 1, 2024), written in Python with Claude as the LLM, builds one of each from the same documents using `from_documents`. `SummaryIndex` serves summarization questions, and `VectorStoreIndex` serves questions about specific context.

```python
from llama_index.core import SimpleDirectoryReader
from llama_index.core import SummaryIndex, VectorStoreIndex

documents = SimpleDirectoryReader("data/paul_graham").load_data()
summary_index = SummaryIndex.from_documents(documents)
vector_index = VectorStoreIndex.from_documents(documents)
```